`low` effort and the elapsed-time technique (a time-matters sentence plus a clock such as `[elapsed 252s]`) are two ways to speed up a single Claude Opus 5.5 agent on the Claude API. In Anthropic's September 24, 2026 runs, `low` saved more time and money but gave up more score. Keeping `medium` effort and adding the sentence and clock scored higher than `low` by 9.2 points on the DRACO research benchmark, 2.5 on Humanity's Last Exam and 11.0 on an internal physics set. The price was a typical task lasting 1.2 to 3.2 times as long.